**Q: Got my PagerDuty API key. Where do I put it so Claude Tag can use it?**

As an admin, follow these steps:

1. Open **Organization settings > Claude Tag > Claude's connectors** (https://claude.ai/admin-settings/claude-tag?access=connectors).
2. Click **Add** and choose **PagerDuty**.
3. Complete the connect form: paste the key into "Claude's API key" and check the "Allowed websites" value, preset to `api.pagerduty.com`.
4. Click **Connect**, which saves the connector.

Before step 4, note that the first credential added for a service from this tab is on in all workspaces and channels as soon as it is saved. If PagerDuty should reach fewer places, look at where a new connector applies before clicking **Connect**.